Before a workload can reach the Claude API through federation, it needs signed proof of two things: which provider vouches for it and which workload it is. The provider appears in the `iss` claim, and the workload is identified by `sub` together with other claims. Most platforms already supply that proof, from the GitHub Actions OIDC endpoint, Azure's Instance Metadata Service (IMDS), Google Cloud's metadata server, or a projected service-account token in Kubernetes. That proof is the JWT issued by the workload's identity provider, and obtaining it is the first step of Workload Identity Federation.